Podcast producers use a show-notes assistant built on Claude Fable 5.1, and its interface lets them click any earlier message and fix a guest's misspelled name. The backend saves the fix and resends the corrected history with the next request.

That edit conflicts with how the Claude API handles thinking blocks, the parts of an assistant turn that carry the model's reasoning. A prefix check passes each block only while everything before it is unchanged: the system prompt, the tool list, and every earlier message. A failed check might or might not result in a 400 error, so an error-free request doesn't prove the check passed.

The history should stay append-only. The name correction belongs in a new user message, and each assistant turn goes back exactly as returned, thinking blocks included. In Python:

```python
messages.append({"role": "assistant", "content": response.content})
```